**Timeline: what remains of one Claude Managed Agents session as the weeks pass**

This timeline follows a session in Claude Managed Agents (beta) that turns an uploaded product catalog into a summary document. It uses a memory store and a vault.

**Day 0.** The sandbox is created. Its state is kept for 30 days, counted from creation.

**Day 1.** A cleanup script reaches the session while it is `running`. A `running` session cannot be deleted, so the script skips it.

**Day 10.** The team archives the session. Archiving keeps the history.

**After day 30.** The retention period for sandbox state has ended. The session history is still there, since it is kept until someone deletes the session.

**Day 44.** An engineer prepares for deletion by copying the events to the team's logs through the events API and downloading the summary document.

**Day 45.** The session is deleted. Its history and the files it produced go with it. The uploaded catalog, the memory store, and the vault remain, and each needs its own deletion.

Until day 45 the transcript persisted because sessions are stateful resources. Managed Agents is not currently eligible for Zero Data Retention (ZDR), apart from self-hosted Managed Agents under Legacy ZDR, and it is not currently eligible for HIPAA Business Associate Agreement (BAA) coverage. Had the team used a self-hosted sandbox, the copies of tool inputs and outputs on its infrastructure would have been its own to retain or delete.